**So far I've only passed `agent: $agent->id` when starting a Managed Agents session in PHP. How do I specify the agent's version as well? The agent uses MCP servers, if that changes anything.**

Swap the bare ID for a typed `BetaManagedAgentsAgentParams`, which carries both the ID and the version. It belongs to the `Anthropic\Beta\Sessions` namespace. Because the agent has MCP servers, the same call also attaches the vaults that hold their credentials:

```php
use Anthropic\Beta\Sessions\BetaManagedAgentsAgentParams;

$session = $client->beta->sessions->create(
    agent: BetaManagedAgentsAgentParams::with(
        id: $agent->id,
        version: $agent->version,
    ),
    environmentID: $environment->id,
    asyncTools: ['type' => 'enabled'],
    vaultIDs: [$vault->id],
);
```

This form is written for Claude PHP SDK 1.0.0 or later. Earlier releases need a `type:` argument on most `::with()` calls.